**My understanding was that one good signature is all `axt-verify` needs to accept a served checkpoint. True?**

Only if your release has a single key built in. A checkpoint is the signed statement that commits to every entry in the Access Transparency transparency log (in beta), and `axt-verify` requires a valid signature from every key built into the release you run.

Two more conditions apply. The origin line must match the origin derived from the organization UUID passed with `--org`. The checkpoint must also be a well-formed signed note; one whose root hash is not 32 bytes, for example, is rejected. A checkpoint that misses any of these requirements makes `axt-verify` exit with status `1`, a verification failure.